**Claude Fable models in Claude Code**

Claude Fable models are the most capable models available in Claude Code, and they suit tasks larger than a single sitting. Setting a goal keeps Fable working toward an outcome. No plan or provider uses a Fable model as its account-type default, so you have to select one explicitly. For Fable 5.2, outside Claude apps gateway sessions:

```bash
claude --model fable
```